`adb devices` is the ADB (Android Debug Bridge) command whose empty output the Zoom plugin's Flutter troubleshooting guide addresses for physical devices:

```bash
adb devices
```

If the list is empty, the guide, which belongs to the Video SDK skill of the Zoom plugin for Claude, says to verify two things. USB or Wireless debugging must be enabled, and the phone must trust the host.